**All five of our admins get the unloaded-comment message, and refreshing does nothing. How is that possible?**

A single stored comment can cause it. The Security posture page in claude.ai loads all of your organization's comments together, so when it cannot load one of them, every member gets "This attestation may have a comment that couldn't be loaded."

In this case a reload might not end the message, which matches what your admins see. The page also does not indicate which comment is responsible. Avoid clearing attestations to hunt for it: each clear irreversibly deletes any comment on that attestation and might not end the message. Since reloading hasn't helped, contact your Anthropic account team.